**What happens if the organization id I pass to the EFS storage template is off? Does the deploy just reject it?**

The parameter's pattern checks format: 1 to 128 lower-case letters, digits, ".", "_" and "-", beginning and ending with a letter or digit. A lower-case hyphenated UUID fits. The real damage from a wrong value shows up in access. The IAM roles in the Enterprise Frontier Safeguards (EFS) CloudFormation template demand an external id built from `OrganizationId` on every assume-role call, so with any other value Anthropic cannot use the roles.

The value to enter is the Anthropic organization id, exactly as you were given it. Your AWS Organizations id is a different identifier and is the wrong one here.